**The common core of every Claude Sonnet 5.6 migration**

Seven starting models have a path to Claude Sonnet 5.6: Claude Sonnet 5.5, 5, 4.6, 4.5 and 4, and Claude Haiku 5.5 and 4.5. Each path has its own extras, but many steps for Messages API code are identical on all of them.

The first concerns reach. The model ID becomes `claude-sonnet-5-6`, and every layer in front of the model must support it: platform, deployment, region, SDK and any gateway.

The second concerns thinking, which Sonnet 5.6 always performs. Code that used to run without it moves to adaptive thinking at `low` effort, with a higher output limit. The relevant request fields look like this:

```json
{
  "model": "claude-sonnet-5-6",
  "output_config": { "effort": "low" }
}
```

Response handling must cope with thinking blocks. An application that shows users thinking text, or the text between tool calls, also sets the thinking display.

Schemas and tools come third. With structured outputs or strict tools, the code handles output that fails its schema, and nonstandard keywords come out of those schemas. Users of an earlier computer use tool version move to the computer use toolset. An MCP server that the API rejects gets a new name.

Measurement closes the list. Developers compare token usage on a few whole requests, try several effort levels before fixing one and measuring cost, and review their prompts. They also handle refusals (`stop_reason: "refusal"`) in every category and configure fallback to another model. All of this is tested in a development environment before production traffic switches.